To see how much each member of an organization has spent so far in the period, together with that member's effective spend limit, the Claude API offers a single listing that covers both values. The request is a GET to this path:

```
GET /v1/organizations/spend_limits/effective
```

The Claude API reference calls this operation List Effective Spend Limits and places it in the beta organization part of its documentation, under spend limits.